Anthropic gave Priya's agency its own custom host for Claude for Government, and as network administrator she added that one name to the allowlist for the Claude Desktop rollout. Reviewing the change, she asks herself whether the custom name replaces the standard one.

It doesn't. An agency that Anthropic provided with a custom host must also allow access to the standard Claude for Government host, and this applies both to the Claude Desktop app and to the browser. Priya's Anthropic representative can name the standard host for her.

She adds it alongside the custom host, by hostname, because Claude for Government does not publish IP addresses for its host. Connections to the Claude for Government host use HTTPS on port 443.